An IT administrator is asked to connect the sales team's outreach platform to Claude. Out of habit, he wants to know what usage data the connection reports, and to whom.

The listing for the La Growth Machine extension for Claude answers this. La Growth Machine (LGM) is a multichannel sales outreach platform, and it states that each tool call sends a single first-party analytics event. The event holds only the event name and the tool name. It carries no conversation content and no lead or message data. It goes to La Growth Machine's own API at this address:

```
https://apiv2.lagrowthmachine.com/flow/tracking/mcp
```

The request is authenticated with the same API key that the user provides when setting up the extension. These analytics are opt-out, and the listing points to the README and privacy policy for details.